Tools and Threads are two tabs of the Inspector side panel in the Claude Console's session viewer for Claude Managed Agents (beta). Tools lists the tools that the session's agents are configured with, each with call counts, failures, and median duration; select one to see its calls and jump to a call in the transcript. Threads lists every thread with its status, context size, and cost; select one for details such as agent, model, context usage, and cost.